Saying yes to bidding on a job does not approve how a line will be made. In Chain 1, with `rfq-to-quote` running or an intake form loaded, a line lacking both a geometry estimate and an approval entry at its revision gets no hours and no price that turn. Claude presents its operation list and tolerance reading, waits for the estimator's yes, and logs it in `gates_passed`, borrowing the routing's revision when the line has none. A customer's price counter on an already released quote skips the question. Anthropic's Claude for Manufacturing plugin calls this checkpoint Gate 3 in its quote-build skill.